**Q: I assumed every Claude model in Microsoft Foundry runs on either hosting option, and the setting only changes which servers are used. Wrong?**

Partly. The setting does change the infrastructure, but it also changes which models you can deploy. Hosted on Anthropic, where inference runs on Anthropic infrastructure, covers all Claude models available on Microsoft Foundry. Hosted on Azure, where inference runs on Azure infrastructure, covers a subset: some Opus, Sonnet, and Haiku models.

You pick the hosting option at the point where you configure the deployment, so confirm beforehand that the model you want is offered under the option you have in mind. A model missing from the Azure-hosted set has to be deployed as Hosted on Anthropic. In both cases Anthropic operates the service.